**Of all the things a humanitarian organization could try AI on, why did the IRC think frontline health data was the right fit?**

Kristy Crabtree of the International Rescue Committee (IRC) told Anthropic that the IRC wants data to drive its decisions but faces significant barriers to using it. She named three: the data is unique to each facility, it could change at any moment, and the challenge is large in scale. By her figure, close to 23,000 healthcare facilities in sub-Saharan Africa have the same problem. Crabtree, the IRC's global lead of technology for programs, put it this way: "We want to take action based on data, but the scale of the data problem made that insurmountable until AI was an opportunity."